While documenting her game studio's Terraform outputs, Lena has to explain what kind of ID appears when a setting traces back to a Slack channel or to that channel's parent. A teammate guessed it would be Slack's own `C`-style code.

The guess is wrong for these levels. In the public-beta Anthropic Terraform provider, the `anthropic_beta_claude_tag_slack_workspace` data source has a `sources` block naming the settings level behind each value. Both `sources.enabled.slack_channel` and `sources.environment_id.slack_channel` hold `slack_channel_id`, a String with the channel's identifier, starting with `slch_`.

The level `sources.enabled.slack_parent_channel` uses the same attribute name, `slack_channel_id`, with the same `slch_` prefix, but there the value identifies the parent channel. Lena's notes therefore need to say which level a value was read from, since the attribute name and prefix alone don't distinguish a channel from its parent.